**Sonnet 4 and Sonnet 4.5 both still show batch prices, so they're both current models everywhere, yes?**

No. A listed price doesn't mean the model is active. In the pricing for the Message Batches API, which processes Claude Messages requests asynchronously, Claude Sonnet 4.5 and Claude Sonnet 4 each appear at $1.50 per million tokens (MTok) of input and $7.50 / MTok of output, and both are marked retired.

The platform where each survives is different. Claude Sonnet 4.5 is retired except on Amazon Bedrock (bedrock-runtime). Claude Sonnet 4 is retired except on Claude Models on Google Cloud (Google managed). Claude Sonnet 4.6 has the identical batch price of $1.50 and $7.50 / MTok and carries no retired label.